**`CLAUDE_CODE_GOOGLE_CREDENTIAL_HOSTS`**

`CLAUDE_CODE_GOOGLE_CREDENTIAL_HOSTS` lists an organization's own hosts so that Claude Desktop 18.57950.2 and later, on 3P with Google Cloud's Agent Platform (formerly Vertex AI), stops refusing a Google credentials file whose `token_url` or `service_account_impersonation_url` names such a host. It goes in the `env` of the Claude Code managed settings on the device. New managed settings can replace Claude Desktop's policy, including the sandbox, so administrators should follow the procedure **Add a key to Claude Code managed settings**. A credential helper is the other remedy.